The organization rate-limit list (`GET /v1/organizations/rate_limits`) and the workspace rate-limit list (`GET /v1/organizations/workspaces/{id}/rate_limits`) are paginated endpoints of the Claude Admin API, the API that manages an Anthropic organization. Both have supported pagination since launch, so one response may leave entries out. They are paged the same way as the other Admin API lists, such as members or workspaces. In the Python SDK, where the accessors are `rate_limits` and `workspaces.rate_limits`, looping over the returned iterator fetches further pages automatically:

```python
for entry in client.beta.organization.rate_limits.list():
    print(entry)
```